**Q: I remember reading that in SEP-1686 the first response comes back right away with the task metadata, and that's my cue to poll. Is that right?**

No, altering the response semantics was the approach of the earlier proposal #1391. SEP-1686, the Model Context Protocol tasks proposal created 2025-10-20, weighed two options for telling a client that a task is ready for polling: return task metadata synchronously in the initial response, or send a notification. It chose the notification, named `notifications/tasks/created`.

In that design, servers that create tasks are required to send the notification. SEP-1686 is kept as a historical record of the experimental tasks feature in the `2025-11-25` specification, and changes made to the protocol after finalization are not reflected in it, so consult the current specification for authoritative requirements.